**Temporarily Active Hooks (Pattern 9)**

Temporarily Active Hooks is Pattern 9 in the Common Hook Patterns reference of the hook-development skill, part of the plugin-dev toolkit in Anthropic's claude-plugins-official GitHub repository. It describes Claude Code hooks that run only when someone explicitly enables them through a flag file, meaning a file whose presence acts as the on switch. The hook script begins by testing whether that file exists. If it is missing, the script stops at once with `exit 0` and does none of its real work.

```bash
FLAG_FILE="$CLAUDE_PROJECT_DIR/.enable-security-scan"

if [ ! -f "$FLAG_FILE" ]; then
  exit 0
fi
```